Anthropic's data controls API sets two kinds of Google Cloud resources for a project on Google Cloud's Agent Platform: Cloud Storage buckets and Cloud KMS keys. These are the buckets and keys that Enterprise Frontier Safeguards, a Zero Data Retention offering for eligible organizations, uses for that project. The API was added as a beta on November 24, 2026. Anthropic has to approve the setting of a key or a bucket.